**Knowing whether a cleanup really finished**

Noor's tutoring app has a button that clears out old practice conversations. She once found leftover files on disk after a cleanup, so she wrote a script that lists the folder afterward to verify that it is gone.

The Claude Agent SDK for TypeScript signals this outcome directly. Version 0.3.319 improved `deleteSession()` to reject with `ENOTEMPTY` if the session's folder could not be fully deleted. Noor's app should await the call and catch the rejection. When it sees `ENOTEMPTY`, it can tell the user that some of the session's files remain, instead of reporting success.

A missing session is a separate case. Version 0.3.352 added `code: 'SESSION_NOT_FOUND'` to the error that `deleteSession()` throws for a session that was not found, so on that version or later her app can distinguish the two failures.